Every January, Helen pays for her software a full year ahead so that her bookkeeping practice has fewer recurring charges to track. She did the same with her annual Claude Pro plan. Now she needs far more weekly capacity and is searching the upgrade options for a way to prepay twelve months of the larger plan.

She won't find one. The Claude Ultra plan, a paid plan for individuals with 10 times the Pro plan's usage every week, is currently available as a monthly subscription only. There is no annual billing option for it.

If Helen moves to Ultra, she will be billed month by month, at $200 per month for a web subscription (mobile pricing may vary by app platform). She should record it as a monthly expense instead of a single yearly payment.